Going over the default Read limits in Claude Code has two possible outcomes. Claude receives an error if the whole file is bigger than 256 KB, or if a read using `offset` or `limit` surpasses the token limit; the message suggests reading a portion with those parameters or searching with Grep. The milder outcome occurs when a whole-file read exceeds the token limit. Claude then gets the file's first page, plus a statement of how much arrived and how to continue with `offset` and `limit`. That statement is the `PARTIAL view` notice.